A grant-writing tool lets a lead agent hand the budget narrative to a subagent in a Claude Managed Agents multiagent session. The lead agent's words appear on screen as they are generated, yet the narrative's pane shows no in-progress text, so the developer suspects a filter bug.

No filter is at fault. Live previews (incremental text requested with `event_deltas[]`) are thread-scoped. The session-level stream, `GET /v1/sessions/{id}/events/stream`, previews only the primary thread, and a child thread's previews are never cross-posted to it. The subagent's text is available on that thread's own stream, which accepts the same parameter:

```text
GET /v1/sessions/{sid}/threads/{tid}/stream?event_deltas[]=agent.message
```

`GET /v1/sessions/{sid}/threads` lists the session's threads. The thread endpoints are beta-gated, so a request without the managed-agents beta header gets a 404.